# Review: making `pbcopy` work in a sandboxed Claude Code project

**Proposed change.** The team has Claude Code sandboxing turned on. The author asks Claude to copy generated text, and Claude runs a Bash command like this one:

```bash
echo "release notes draft" | pbcopy
```

The clipboard stays unchanged afterward, so the change adds `pbcopy *`, `wl-copy *` and `xclip *` to `excludedCommands`, with the aim of running these tools outside the sandbox.

**Comment 1: the diagnosis is right.** With sandboxing on, clipboard utilities such as `pbcopy`, `xclip` and `wl-copy` can fail to reach the system clipboard when they run inside a sandboxed Bash command.

**Comment 2: the fix falls short.** The failing command is a pipe. When Claude pipes text to one of these tools, listing the tool in `excludedCommands` doesn't on its own take that call out of the sandbox.

**Comment 3: use `/copy`.** Ask Claude to print the content in its response, then run `/copy`. That command writes to the clipboard from the Claude Code process itself and not from a sandboxed command, so sandboxing doesn't block it.

**Comment 4: it covers the other cases raised.** One teammate wants only the snippet, and `/copy` can copy a single code block in place of the full response. Another works over SSH, where the clipboard write might not reach the terminal. For that situation, `/copy` also saves what it copied to a file and prints the path.

**Verdict.** Drop the three entries and document the `/copy` workflow.